# Planning note: scoping a move to Anthropic Python SDK v1

This note sizes the work of taking a codebase from a `0.x` release of the Anthropic Python SDK to version 1.

## Environment

One requirement changes. The oldest supported Python is now 3.10, up from 3.9, so any machine or image on Python 3.9 needs a newer interpreter. The plan needs no other environment work, and no Pydantic migration belongs in it, because v1 of the SDK supports both Pydantic v1 and Pydantic v2.

## Code areas to audit

| Area | Change in v1 |
|---|---|
| HTTP layer | The SDK is built on `httpx2` instead of `httpx` |
| Raw responses | `.with_raw_response` returns the new response classes |
| Text generation | The legacy Text Completions API is removed |
| Requests | Deprecated request parameters are removed |
| Imports | Deprecated type aliases and exports are removed |
| Helpers | Deprecated helper arguments and behaviour are removed |
| Header names | They are matched case-insensitively |
| Header values | `bytes` values no longer work |
| Bedrock configuration | A region is now required |
| Bedrock streaming | Unknown streaming events are skipped |

## Finding the affected lines

A static type checker does most of the searching. Once v1 is installed, `pyright` or `mypy` reports almost all of these changes as errors, and the error list serves as the migration checklist. This is worth doing even on a project that does not normally run a type checker. The coverage is almost complete rather than complete, so the table above remains the list to check the finished work against.